**Plugins that keep defining tools over a long session**

A plugin host on the Claude Messages API might define tools by value turn after turn with the `inline-tools-2026-09-15` beta header. What accumulates is bounded. Counting only tools defined after the first user message that are still available after a given message, the ceiling is 10,000 tools, and their definitions together may reach 4 MB (4,194,304 bytes). Crossing either line after any message in the conversation produces a 400 error with `error.details.error_code` set to `available_tools_limit_exceeded`.